Legacy ZDR, a Zero Data Retention setting for Claude workspaces, restricts access to models that require data retention. Such a model works only if Anthropic has authorized the organization to use it under Legacy ZDR; otherwise the requests fail. The organization can send them from a workspace on Enterprise Frontier Safeguards (EFS), which is in beta. It can also use a workspace on Anthropic-managed storage, where Anthropic stores encrypted copies of prompts and responses.